The doc-coauthoring skill, published in Anthropic's anthropics/skills GitHub repository, includes a rule for unfamiliar names that come up during Context Gathering, the first stage of its document-writing workflow. When a user mentions entities or projects that are unknown to Claude, Claude is to ask whether connected tools should be searched to learn more. It must then wait for the user's confirmation before it runs any search.